**Q: We run both NetSuite and Xero through TRES. I expect the invoice matching skill will ask which one I mean. Will it?**

Yes. The `tres-invoice-bill-matching` skill in the TRES Finance plugin for Claude Code acts on how many ERPs (accounting systems) are connected. With several, it asks which to use, because different ERPs have separate invoice and bill stores. With exactly one, it uses that ERP implicitly and names the company and app: "Matching against **{companyName}** ({integratedApp})." With none, it tells you to connect one before matching can happen, points you to https://app.tres.finance/settings/integrations, and stops.